A percentage that should stay between 0 and 100 can be typed as a number in a Claude structured outputs schema, but its range can't be declared there. The Claude API answers the following with a 400 error:

```json
{ "type": "number", "minimum": 0, "maximum": 100 }
```

Remove the bounds from a hand-written schema, or rely on an SDK helper, since most of them can transform schemas containing unsupported constraints. The rejected category is numerical constraints, which includes `minimum`, `maximum`, and `multipleOf`. Claude 5.5 and earlier models follow some different rules.